**`case_id` path parameter of Get Review Case (Claude API, beta)**

`case_id` is the path parameter of the Claude API's beta Get Review Case endpoint, `GET /v1/compliance/review/cases/{case_id}`. It is a string, and it holds the ID of the compliance review case to read. Case IDs have the form `rvc_...`. A compliance review case is the record of an organization's messages that Anthropic flagged and sent to the organization to review, and `case_id` selects which one the endpoint returns.